# What the client still owes a session after an interrupt

Stopping an agent's turn is quick in Claude Managed Agents (beta): the client sends `user.interrupt`. When the agent has dynamic workflow runs open, each executing a workflow it wrote through a set of threads, the interrupt leaves those runs open and leaves several duties with the client.

The first duty is answering tool calls. A thread in a run may have issued a call before the interrupt, and that call might still be waiting. The client answers every such call. For a call that asks for confirmation and is no longer wanted, the answer is a denial, which cancels it.

The second duty is telling the agent to go on, if that is what the user wants. After an interrupt the runs might wait for a `user.message` asking the agent to continue them. One condition comes first: when the session is `idle` with `budget_reached`, the budget has to be raised or removed before the message is sent.

Time is the third concern. A paused run's lifetime might keep passing, so a run that is left alone can end with `timeout_error`. An interrupt therefore isn't a dependable way to park a long job until later.

The last duty is collecting results. Any run that ends after the interrupt, by timeout or otherwise, still sends `workflow_run.status_ended`. The agent's own turn on the ending notice might not come, so the client shouldn't rely on the agent to report the outcome unprompted. It can send a `user.message`, or it can read the run's `result` itself.